Requests for quotation (RFQs) reach a plant in no standard format, so someone has to pull the details out of whatever the customer sent. According to arrival-formats.md, a reference file in Anthropic's Claude for Manufacturing plugin, that job is mechanical and high in volume, yet it currently falls to the department's most expensive person. The lack of a standard format is the problem that the plugin's customer-inquiry-intake skill was written to solve.